**The group edit form and "Edit settings"**

The edit form for a Claude Enterprise group opens when an admin clicks that group in the groups list under Organization settings > Groups. It allows changes to the group name, display name, custom role assignments, visibility settings, and members. "Edit settings" is the bulk option: the button appears once groups are selected with their checkboxes, and it changes settings for several groups at once. Groups synced from an identity provider via SCIM are an exception, since they can't be renamed in Claude and their members are managed in the provider.